**Which host values does the Claude Tag API reject?**

*My plan was a block rule for `*`, then allow rules for `localhost` and `*.com`. Will that fly?*

None of those three will. The Claude Tag API (beta, Claude Enterprise organizations only) restricts what a domain entry's `hosts` list may hold. The bare wildcard `*`, which matches every host, is permitted only in an allow entry, and only when that entry has no other host. A block entry can't use it. The API refuses a name without a dot, which rules out `localhost`, and it refuses a wildcard over a top-level domain, which rules out `*.com`.

The permitted use of `*` looks like this:

```json
{
  "match": {"hosts": ["*"]},
  "action": {"type": "allow"}
}
```